A developer may see a Claude API request rejected with 400 or 403 although the API key is valid. If the request came from code running inside a Claude Managed Agents cloud sandbox and the message is one of the sandbox-restriction messages, the cause is the sandbox's `limited` networking mode. Relocating the call so that it runs outside the sandbox resolves it. Some calls from `limited` sandboxes fail with 404 instead. Managed Agents is in beta under the header `managed-agents-2026-04-01`.